**Q: Is there a way to isolate long-context usage, fast mode usage or US inference in our Claude Enterprise token numbers?**

Yes, the legacy `GET /v1/organizations/analytics/usage_report` endpoint has a filter and a matching `group_by[]` value for each:

| Filter | Selects by | Values | `group_by[]` value |
|---|---|---|---|
| `context_windows[]` | context-window pricing tier | `0-200k`, `200k-1M` | `context_window` |
| `speeds[]` | inference mode | `fast`, `standard` | `speed` |
| `inference_geos[]` | inference region | `global`, `us`, `not_available` | `inference_geo` |

The region value `not_available` matches rows where the region is unset. A filter restricts which usage is counted, while the `group_by[]` value breaks out one row per value. This request returns fast mode usage, split by context-window tier:

```
GET /v1/organizations/analytics/usage_report?starting_at=2026-03-01T00:00:00Z&speeds[]=fast&group_by[]=context_window
```